Late in a long refactoring session, Ingrid sees text flicker in at the far right of the row where her model name and branch normally sit. Earlier it mentioned an update; now it warns that context is running low. She maintains an open-source library and wonders how her script learned to print either message.

It didn't. That row holds her custom status line, the bar in Claude Code that shows her shell script's output. Outside fullscreen rendering, Claude Code shares the row with notifications. System notifications such as auto-updates display on the right side of the row, and transient notifications such as the context-low warning cycle through the same area.

Nothing needs fixing. If a notification doesn't fit beside her status line text, it moves to a row below. In fullscreen rendering the arrangement differs, because Claude Code gives notifications their own row.